While reviewing a pull request, Oskar, a tech lead at a logistics firm, sees an Android call into Zoom's meeting library that he does not recognize. He wants to check it against Zoom's own documentation before approving the change.

The zoom-meeting-sdk-android skill in the partner-built Zoom plugin (anthropics/knowledge-work-plugins) names its key sources, and two of them are web addresses. The Zoom Meeting SDK for Android docs are at https://developers.zoom.us/docs/meeting-sdk/android/. The API reference is at https://marketplacefront.zoom.us/sdk/meeting/android/index.html.

The two are on different hosts: the docs on developers.zoom.us and the API reference on marketplacefront.zoom.us. Oskar opens the API reference for the unfamiliar call and keeps the docs at hand for the Android SDK more generally. The skill also lists a broader guide inside the plugin, at `../SKILL.md` relative to the Android skill.